The volunteer maintaining a community theatre's Claude-powered program-notes writer wants to score it, so he pastes his memory of the prompt into a fresh script. His copy has no tools and may not even use the production model.

In an eval, "the app" is the flow's entry point: the function, endpoint or script that takes a user input and produces the output that matters. He should find it and read enough of its code to learn five things:

- the model;
- the provider it calls, whether the first-party Anthropic API, Claude Platform on AWS, Amazon Bedrock, Vertex AI or Foundry;
- the system prompt;
- the tools;
- the output shape, which may be text, JSON, a tool trajectory or a file.

The runner, usually a plain Python script, should then measure real outcomes through that entry point whenever it can.